**Q: My MCP server works perfectly in Claude Code and Claude Desktop, so the server must be fine. Doesn't that mean the Claude for M365 add-in is broken?**

Not necessarily. Claude Desktop and Claude Code don't enforce CORS, the browser rules that control whether a page may call a server on another origin. A server with missing CORS headers can therefore succeed in both apps and still fail as a connector in the Office add-in, whose requests go through the browser.

Success in those two apps tells you nothing about the server's CORS setup. If you deploy the add-ins through Amazon Bedrock, Google Cloud Vertex AI, Microsoft Foundry or an LLM gateway, check the server against the add-in's CORS requirements for connectors.